**Caching and tracked changes in Claude Data**

Claude Data, formerly Claude Dashboards, supports caching so that dashboards load faster. Previously, every dashboard would reload on every load; now refresh cadences can be set on a per-dashboard basis. Claude Data also has tracked changes, which let a user see who has made edits and roll back to a specific version if needed.